**Can a repo hold read-only access that the read-only list isn't showing?**

*A colleague says she granted `acme/docs` both kinds of access in claude.ai, but my Claude Tag Bundle read shows it once.*

She can be right. A person can give one repository both write and read-only access in claude.ai, and Get Bundle Repositories in the Claude Tag API (beta, Claude Enterprise organizations only) shows a repository with write access only in the write access list. If you drop `acme/docs` from that list alone, it appears in the read-only list. To remove both kinds, send Update Bundle Repositories both lists without it, keeping the other entries:

```json
{"repositories": ["acme/web"], "read_only_repositories": ["acme/handbook"]}
```